# FAQ: who controls a pause on self-hosted Claude Managed Agents, and what lasts

**Risk detection paused my agent. Can I unpause it as its creator?**
Not unless you are an administrator. An automatic pause can be lifted only by an administrator, and lifting it isn't final, since the following check can pause the agent once more.

**I can't find "unpause" in the server's console. Where is it?**
The console's name for unpausing is **Resume**.

**An administrator paused the agent. Can I archive one of its sessions in the meantime?**
With the built-in roles, no. During an administrator's pause, archiving is limited to administrators.

**Is archiving a safe way to set a session aside?**
Treat it as permanent, because it can't be reversed. The session's `/workspace` can be lost when the stack next checks, and that check can come immediately. Complete all the steps for stopping the sandbox and copy the files before you archive.

**Does a pause survive a database restore?**
Only if the backup contains it. A pause request newer than the backup is lost in the restore, and so is a newer forced stop. Agents that you had stopped can then work again.

**The agent is active again, but its workflow run isn't moving. Why?**
Runs that paused with the agent stay paused after the unpause. Send the run's session a message asking the agent to resume the run.

**Did the run's time limit freeze during the pause?**
No. Paused time counts toward a workflow run's time limit.